`ENABLE_BETA_TRACING_DETAILED` controls detailed tracing and `OTEL_LOG_RAW_API_BODIES` controls raw API body capture in Claude Code. When either arrives through server-managed settings (Claude for Teams and Claude for Enterprise) with a falsy value such as `0` or `false`, it applies without the security approval dialog, since it only turns the feature off. Every other non-empty value requires approval. This block needs none:

```json
{
  "env": {
    "ENABLE_BETA_TRACING_DETAILED": "0",
    "OTEL_LOG_RAW_API_BODIES": "false"
  }
}
```